The PayPal MCP server, a Model Context Protocol connector in the Claude marketplace, lets AI assistants programmatically access and manage several parts of PayPal, according to its listing. The areas named are PayPal account information, transaction details and payment processing. The listing adds "potentially other financial services offered by PayPal," a phrase that presents those further services as a possibility.